# Handover letter: the Go service and its refusal fallback

Hello, and welcome to the summarizer service. It calls Claude with the Go SDK and uses the beta client-side refusal fallback, which resends a refused message to another model. Here is what I wish I had known at the start.

Everything lives in the `betafallback` package. The middleware is `betafallback.BetaRefusalFallbackMiddleware()`, and the state is built and passed like this:

```go
state := &betafallback.BetaFallbackState{}
opt := betafallback.WithBetaFallbackState(state)
```

Leave the middleware registered on the client. That position lets it receive the request before a cloud platform's client rewrites it. Order matters for our own middleware as well: a retry flows only through what was registered after the fallback middleware, so anything placed earlier never sees the retries.

You won't find a `betas` setting. Python, TypeScript, C#, Java and Ruby have one, defaulting to `fallback-credit-2026-07-01`, but Go, like PHP, sends that beta unconditionally.

On non-streaming calls, an error from a retry is raised to our code. One case adds a step first: when the error is a 400 and the retry had a credit token, the SDK sends it one more time without the token.

Before changing models, check the twelve that the feature supports:

- Fable: `claude-fable-5-2`, `claude-fable-5-1`, `claude-fable-5`
- Mythos: `claude-mythos-5-2`, `claude-mythos-5-1`, `claude-mythos-5`
- Opus: `claude-opus-5-6`, `claude-opus-5-5`, `claude-opus-5`
- Sonnet: `claude-sonnet-5-6`, `claude-sonnet-5-5`
- Haiku: `claude-haiku-5-5`